The Files API lets a Claude application upload content to `/v1/files` once and reuse it by `file_id`, but it cannot be counted on for HIPAA or zero data retention (ZDR) handling. The endpoint is not eligible for either. An application whose data must be handled under HIPAA gets no such coverage from the Files API, and the same is true when the requirement is ZDR. Stored files persist until explicit deletion or their configured expiration.